Users of a wedding planning chat app complain that the assistant keeps interrupting itself: "Earlier I called it a venue hall, but I should have said banquet hall." The slip changes nothing about their plans, and the commentary clutters the conversation.

Claude Opus 5 narrates corrections to its earlier statements more than prior models do, which can be undesirable in a user-facing product. An instruction can limit the narration to corrections that matter:

```text
Only correct an earlier statement when the error would change the user's code, conclusions, or decisions. State corrections plainly and briefly, then continue the task. For slips that change nothing for the user, make the fix and move on without noting it.
```

By this rule, a wrong deposit deadline warrants a short, plain correction because it affects a decision, while the wording slip is fixed without comment.